Reliability is often better when Claude receives several focused requests in sequence than when every instruction is packed into one complex prompt. Setting up the additional requests can look like more effort, and the improvement is a frequent outcome, not a guaranteed one. Developers building more sophisticated Claude-powered applications regularly reach for this approach, which is known as a chaining workflow.